**Reading `stop_reason: "refusal"` on ordinary coding work**

`stop_reason: "refusal"` signals that a request to Claude Fable 5.1 was blocked. When the coding task was benign, the block can be a false positive, meaning that the model's safety classifiers stopped something harmless. Three circumstances raise the likelihood. One is compile-check phrasing, where the prompt asks whether a program compiles without errors. Another is code in a lesser-known programming language. The third is a tool that returns base64-encoded data into the model's context.